**WeWeb plugin: other workflow tools and environment variables**

The WeWeb plugin on the Claude marketplace, used to build WeWeb projects with Claude, lists workflow tools beyond its backend workflow ones, plus a tool for environment variables:

```
createAppWorkflow
createPageWorkflow
createElementWorkflow
createFunctionWorkflow
createEnvVariable
```

By name, the first four create app, page, element and function workflows. The fifth, `createEnvVariable`, is for creating environment variables.